Once a backup model was configured, the developer of a mystery-game generator deleted the code that shows "we couldn't write this scene". Now a player occasionally gets a broken screen, and the response behind it carries `stop_reason: "refusal"`.

The Claude API's server-side `fallbacks` parameter (beta) re-runs a request on the fallback model when `claude-fable-5-2` declines it, but it does not guarantee an answer, because the fallback model can itself refuse. A `"refusal"` stop reason on the final response means that the whole chain refused. The Python code still needs that branch:

```python
response = client.beta.messages.create(
    model="claude-fable-5-2",
    max_tokens=16000,
    betas=["server-side-fallback-2026-07-01"],
    fallbacks=[{"model": "claude-opus-4-8"}],
    messages=[{"role": "user", "content": scene_request}],
)

if response.stop_reason == "refusal" and response.stop_details:
    print(f"Category: {response.stop_details.category}")
    print(f"Explanation: {response.stop_details.explanation}")
```

Here a refusal means that both `claude-fable-5-2` and `claude-opus-4-8` declined. The `stop_details` object holds structured information about the refusal, and its category can be `None`.